**Is it right that Cox's head of AI prefers a handful of valuable projects to lots of experiments?**

Yes. Eric Pace, Head of AI at Cox Communications, put it this way in a Q&A with Anthropic published June 25, 2026: "I don't need a thousand flowers to bloom, I need 10 that produce value." He said it while explaining how a company of 15,000 colleagues keeps its AI work from splintering into disconnected projects. Cox sends ideas through a funnel in which people have room to build, but inside a construct that the company provides and where use cases can be gated.